**Q: My teammate says heavily sourced answers from Claude's web search cost more because every quoted snippet and link is billed as output. True?**

Your teammate is mistaken about those fields. In citations from the Claude API's web search tool, `cited_text` (the excerpt of up to 150 characters), `title` and `url` count toward neither input nor output token usage. The exemption covers both directions, so the three fields aren't added to `input_tokens` or to `output_tokens`.

The searches themselves are a separate matter. Web search usage is charged on top of token usage, and a Messages API response reports the number of searches in `usage.server_tool_use.web_search_requests`. Look at that count and at the two token totals when comparing the cost of different answers.